**Where can I see what a `cmek_preserve` event looks like before I write a parser?**

*Never handled one, so I need a sample and the reason values.*

Look at the Access Transparency documentation on CMEK content preservation, which was expanded on July 10, 2026. That update added an example event payload, a filter example, and two preservation reason codes for `cmek_preserve` events:

- `policy_violation_investigation`
- `csae_report`

It also clarified when the event is written: a preservation event is recorded whether a human reviewer initiated the preservation or an automated safety pipeline did. Your parser should expect events from both origins and shouldn't label each one as a manual action simply because it exists.